Quantium spent two decades building data assets for banks, governments, retailers and health organizations, and its executive Justin Spratt said that history gave the Australian firm the data foundation, customer relationships and operational track record for AI consulting. In a Q&A with Anthropic, he called retail and financial services the usual sources of demand, and named mining as a meaningful growth area as well, because operational safety work at remote sites is checklist-heavy and investment-rich.